**The sample I copied for capping a Claude Enterprise user sends no period or currency. How do I confirm what was stored?**

Read the response. `POST /v1/organizations/spend_limits` in the Spend Limits API returns a `spend_limit` object with `id`, `created_at`, `updated_at`, `scope`, `amount`, `currency` and `period`. Anthropic's example passes only `scope` and `amount`, and gets this back:

```json
{
  "type": "spend_limit",
  "id": "spl_01RsTuVwXyZaBcDeFgHiJk",
  "created_at": "2026-05-11T10:02:44Z",
  "updated_at": "2026-05-11T10:02:44Z",
  "scope": { "type": "user", "user_id": "user_01AbCdEfGh" },
  "amount": "75000",
  "currency": "USD",
  "period": "monthly"
}
```

That describes a $750.00 monthly override, since `amount` is in minor units of the organization's billing currency. `monthly` is the only supported period, but treat the field as an open set. Keep the `id` if you may remove the override later.